The ovens at a wholesale bakery are being replaced, so production stops for nine days. An agent that drafts the next morning's baking plan every evening has nothing to plan until then, and the developer sees two calls that both seem to switch it off.

The job is a scheduled deployment in Claude Managed Agents (beta), meaning an agent run on a recurring cron schedule. For a temporary stop, the right call is PauseDeployment, because it is reversible:

```
POST /v1/deployments/{deployment_id}/pause
```

ArchiveDeployment, `POST /v1/deployments/{deployment_id}/archive`, would stop the schedule as well, but it is terminal and makes the deployment immutable. That suits a job that will never return, which is not the bakery's case.

In the Python and TypeScript SDKs, the two methods are `client.beta.deployments.pause` and `client.beta.deployments.archive`. When the new ovens are in, `client.beta.deployments.unpause` resumes the schedule from its next occurrence.